**Reclaiming disk space after a restore**

*Two databases are eating our disk since we restored self-hosted Claude Managed Agents. We have a Kubernetes deployment and a Compose one. How do I remove the leftover?*

The leftover is the `_upgraded` database, which holds what clients wrote between the backup and the restore. Dropping it is permanent, so be sure that those records aren't needed.

On Kubernetes, connect to the `postgres` database as a database administrator and run:

```sql
DROP DATABASE <database>_upgraded;
```

On Docker Compose, run this in the old Compose directory:

```bash
docker compose exec -T postgres sh -c 'psql -U "$POSTGRES_USER" -d postgres -c "DROP DATABASE ${POSTGRES_DB}_upgraded"'
```